`bytes` header values are a breaking change in the `anthropic` Python SDK 1.x: they now raise an error. During an upgrade from 0.x, check the headers the code supplies, such as those in `default_headers` and `extra_headers`, and convert each `bytes` value to a string with `.decode()`.

```python
tag = b"batch-7"

# Raises on 1.x
client.with_options(default_headers={"X-Tag": tag})

# Fixed
client.with_options(default_headers={"X-Tag": tag.decode()})
```